Unit tests written from an analysis of the real implementation, docstrings and comments placed into existing code, and a README for the repository are all things a developer can ask Claude to produce in the files themselves. These jobs are known as test creation and documentation generation. Both are example uses of the Anthropic-defined text editor tool, which a Messages API request provides to a supported model such as claude-haiku-5-5 under the name `str_replace_based_edit_tool`.